**One server didn't come across from Claude Desktop**

Emily Kozak imported five MCP servers (tool connections) from Claude Desktop into Claude Code on her Mac using `claude mcp add-from-claude-desktop`. Four arrived. The fifth, which she had named `Team Notes`, was reported as rejected.

The space in the name is the cause. Any server added through a `claude mcp` command must have a name made only of letters, numbers, hyphens, and underscores. Claude Desktop has no such rule, so it accepted `Team Notes`, but the import can't carry a name with any other character.

One bad name doesn't spoil the run. The import names each server it rejects, skips it, and goes on to import the rest of the selection, which is why Emily's other four servers are ready. A name such as `team-notes` or `team_notes` fits the allowed characters.